To authenticate a Ruby application to Claude in Microsoft Foundry with Microsoft Entra ID, the developer passes a token provider to the client. Anthropic's example provider relies on the Azure CLI for tokens and therefore needs that CLI on the machine. The Ruby SDK itself is added with Bundler:

```bash
bundle add anthropic
```

PHP applications reach Foundry by requiring Anthropic's SDK and Guzzle in one Composer command:

```bash
composer require "anthropic-ai/sdk" "guzzlehttp/guzzle:^7"
```